The client-report skill, which generates client-facing performance reports in Anthropic's anthropics/financial-services GitHub repository, lists five trigger phrases in the description field of its SKILL.md file. They are "client report", "performance report", "quarterly report for [client]", "generate reports" and "client statement". The third phrase contains the bracketed placeholder [client].